**Our lab is about to start converting instrument exports to Allotrope format. What usually goes wrong?**

Three common issues are named in the ASM schema overview, part of the instrument-data-to-allotrope skill in Anthropic's bio-research plugin: missing fields, unit variations and date formats. ASM here means the Allotrope Simple Model, the JSON-based standard for laboratory instrument data.

Missing fields arise because not all instrument exports contain all ASM fields, and the overview's advice is to report completeness. Unit variations come from instruments using different unit formats, which the allotropy library normalizes, for instance turning "cells/mL" into "(cell/mL)". On date formats, ASM uses ISO 8601, as in `2024-01-15T10:30:00Z`.